**Briefing for engineering teams: Anthropic's guidance on Claude Code subagents**

**The document.** "How and when to use subagents in Claude Code" is an Anthropic article dated April 7, 2026. It covers when it makes sense to use subagents, how to invoke them, and when the overhead isn't worth it. Subagents are self-contained agents that Claude Code runs in separate context windows.

**Who decides to delegate.** Often Claude Code spawns subagents on its own to handle the tasks it is assigned. Developers have two further options: directing that behavior explicitly, and defining reusable specialists that Claude delegates to automatically.

**Where delegation pays off.** Five categories of work are named in the article:

- Research-heavy tasks
- Multiple independent tasks
- Work that needs a fresh perspective
- Verification before committing
- Pipeline workflows

**When to standardize.** If people keep asking for the same kind of subagent, such as a test writer, a docs proofreader or a security reviewer, it can be defined once as a custom subagent. The article says this works best when a specialist should be on hand for automatic delegation, when a tightly scoped system prompt and restricted tools benefit the work, or when the configuration should be shared across a team or reused across projects.

**Where definitions live.** A custom subagent is a markdown file. Files in `.claude/agents/` are project-level and shared with the team, while files in `~/.claude/agents/` are user-level and available across all of that user's projects. Every definition carries its own system prompt and tool permissions, and a model of its own is optional.